**Q: I've used plenty of workplace search tools. I take it Anthropic's enterprise-search plugin hands back the usual list of raw hits for me to read through?**

A: It isn't meant to. The plugin's search skill tells Claude to synthesize results into answers rather than just list raw search results. It also tells Claude to include source attribution so that users can dig deeper. For a factual or decision query, the skill's format puts the direct answer first and follows it with attribution lines such as these, where `~~chat` and `~~email` are placeholders for the user's connected chat and email tools:

```
Sources:
- [Source 1: brief description] (~~chat, #channel, date)
- [Source 2: brief description] (~~email, from person, date)
```